Access to a Claude project can extend to everyone in an organization or only to the members who hold a certain organization-level role. `GET /v1/compliance/apps/projects/{project_id}/collaborators`, the List project collaborators endpoint of the Claude Compliance API, represents the two cases differently. The organization-wide grant identifies the organization by UUID in `organization_uuid` and has `type: "organization"`. The grant to holders of an org-level role names that role in the `organization_role` field and has `type: "organization_role"`.